Developers at a small game studio keep asking their Slack assistant where a certain bug might live, but the assistant has no copy of their code to look through.

One extension suggested by the Slack × Claude Managed Agents quickstart in anthropics/claude-quickstarts solves this by mounting a GitHub repository into the session container. The mount is requested when the session is created, by passing a `resources` entry on `sessions.create`:

```
resources: [{type: "github_repository", ...}]
```

This is a session-side change, and the quickstart keeps those in `src/agent.ts`. The `...` stands for fields not shown here; the quickstart's CLAUDE.md says to pull exact shapes from the `/claude-api` skill's `shared/managed-agents-*.md` docs rather than guess. Like the other extensions, it is offered after the base bridge works.